A developer using Linux inside Windows prepares a sandboxed command for a project on his C: drive, decides not to run it, and still finds an empty file in the folder.

On a Windows drive under WSL 2 (`/mnt/c`, a 9p mount), the Windows ACL decides what can be created, and Linux is told nothing of it: every folder looks writable. The only way to know is to try. There, and only there, Anthropic Sandbox Runtime (srt) makes the mount point for an absent `denyWrite` path itself while wrapping the command, instead of leaving it to bubblewrap at run time. It stays on the drive, even for a command never run, until `cleanupAfterCommand()` or `reset()`. A file deny in a folder that takes subfolders but no files (`C:\`) is covered by an empty directory.